**Troubleshooting: Claude doesn't create files, or can't reach an online resource**

This entry covers code execution and file creation, the Claude feature that runs code in a conversation to produce files, on the Free, Pro, Max, Ultra and Team plans.

**Claude doesn't create files on a Free, Pro, Max or Ultra plan.** The feature may be toggled off. On the web or Claude Desktop, go to Settings > Capabilities and switch on Code execution and file creation. If you can't find that label, look for Create and edit files, its name in the updated Settings layout. In Claude for iOS or Android, open Settings from the side menu by tapping the gear (or your initials or photo), select "Capabilities", and use the Code execution and file creation toggle.

**Claude can't reach an external data source on one of those plans.** On the web or Claude Desktop, toggle Allow network egress on. That setting gives Claude access to external data sources.

**Claude doesn't create files on a Team plan.** The feature is on by default at the organization level, but an organization owner can disable it. Ask an owner to check Organization settings > Capabilities.

**On a Team plan, packages install but other sites are unreachable.** This matches the Team default, which has Allow network egress toggled on for package managers only. That level lets Claude install software packages from approved package managers (npm, PyPI, GitHub and others). It balances functionality with security, and some advanced features may be limited under it. An owner can change or disable network access in Organization settings > Capabilities.